Client Authorization, also called the Chatbot flow, is described as the simplest Zoom OAuth flow in the OAuth flows guide of the Zoom plugin, a partner-built Claude plugin in Anthropic's knowledge-work-plugins repository. The app sends its client ID and client secret and receives a token. The flow is limited to Team Chat bot operations, and its scope is primarily `imchat:bot`. No refresh token is issued, so the app must request a new token once the current one expires.

```javascript
const response = await axios.post(
  'https://zoom.us/oauth/token',
  qs.stringify({
    grant_type: 'client_credentials'
  }),
  {
    headers: {
      'Authorization': `Basic ${Buffer.from(
        `${process.env.ZOOM_CLIENT_ID}:${process.env.ZOOM_CLIENT_SECRET}`
      ).toString('base64')}`,
      'Content-Type': 'application/x-www-form-urlencoded'
    }
  }
);
```